The catalog-listings skill of the merchant agent in Anthropic's anthropics/commerce-agents repository covers edits made from material the operator supplies, the operator being the staff member who works with the agent. When that person pastes a spec sheet or a note, the skill tells Claude to put its facts into the listing in the brand voice. Any fields the pasted material does not cover are to be listed as open questions in the same reply.